The Zoom plugin's "Server-to-Server OAuth With Webhooks" guide, part of a partner-built Claude plugin in Anthropic's knowledge-work-plugins repository, makes two key clarifications. One is that Zoom webhooks do not "use" your Server-to-Server (S2S) token: they are pushed to your endpoint and verified via webhook secrets/signatures. The other is stated this way: "REST API calls and webhook ingestion are separate authentication planes."